**`Proxy or jump host didn’t connect` in Claude Desktop**

`Proxy or jump host didn’t connect` is an SSH error in Claude Desktop that concerns a `ProxyCommand` from `~/.ssh/config` or a jump host, a machine between your computer and the remote one. `Check the proxy or jump host for <host>` is handled the same way, with `<host>` standing for the machine's name. Select **View details** to read the output from the jump host or the `ProxyCommand`. If that output doesn't show the cause, try the connection by running `ssh` in a terminal.